**Q: I'm weighing response speed against answer quality for my own assistant. Has anyone at Shopify said how Claude did on that balance for Sidekick?**

Andrew McNamara, Vice-President & Head of Machine Learning at Shopify, addressed it in Anthropic's case study on the company. Speaking about Claude on Google Cloud for Sidekick, Shopify's AI commerce assistant, he said: "The reasoning capabilities are great and the trade-off between latency and quality is the perfect sweet spot for us." Latency here means the delay before a response arrives. His remark is Shopify's assessment of its own use case, a conversational assistant for merchants, and the case study names Claude Sonnet 4.5 as the model Sidekick used at the time.